A paraprofessional is asked to sort a stack of fraction quizzes using an answer guide, but entries such as "weak on fractions" give him nothing to match against the papers.

Anthropic's `k12-check-for-understanding` skill has Claude write teacher-facing notes that avoid this problem. For each item, the notes say what each response reveals: one row per choice for a multiple-choice item, and the expected response types for a constructed-response item, where students write their own answer. Each entry describes observable behavior, meaning what the student writes, draws or circles, and not an inferential label.

The skill gives a contrast. "Adds the denominators as well as the numerators" is usable. "Doesn't understand fraction addition" is not. With entries of the first kind, the paraprofessional can compare a paper with a row and place it.